A HubSpot lead with activity in the past 24 hours loses 25 points from its composite score, the overall 0–100 total. The deduction shrinks as the last activity gets older: 10 points when it happened 1–3 days ago, 5 points when it happened 4–7 days ago, and nothing when more than 7 days have passed. This sliding deduction is called the recency penalty, and it is defined in the lead-triage skill of Anthropic's Small Business plugin.